**Two of our preserved-thinking bugs on Claude Fable 5.1 are both Tier 2: a tool schema that gets rebuilt and a reminder that gets stripped. Which goes first? And does a really long, badly hit conversation bump its cause up a tier?**

Take whichever of the two loses more reasoning. In a Claude API preserved-thinking migration, causes of mismatched `thinking` blocks get a severity tier from 0 (fine, not an edit) through 1 (accidental), 2 (fixable) and 3 (recurring) to 4 (stop). You rank by tier first, and reasoning lost only settles the order inside one tier.

On your second question, no. The tier describes the cause of the edit and isn't a property of any single conversation, so the stripped reminder stays Tier 2 however much one chat lost.